A junior developer named Yuki is prototyping a Windows tool for fitness instructors who teach online. Her code tries to grab camera frames right after it asks to enter the class, and she isn't sure that this is the right moment.

It is too early. The raw video capture guide for the Zoom Windows Meeting SDK, part of the Zoom plugin for Claude, makes joining successfully the first step of its workflow and lists three things that must be done before video is captured:

1. Initialize the SDK.
2. Authenticate with a JWT token.
3. Join the meeting successfully, which is marked by the status `MEETING_STATUS_INMEETING`.

Yuki should therefore hold her capture code until the meeting reports `MEETING_STATUS_INMEETING`. The guide points to the plugin's Authentication Pattern document, `authentication-pattern.md`, for this setup.